The `allowedWorkspaceFolders` list, or its read-only entries, can change while Claude Code engines are running on SSH hosts for Claude Desktop SSH remote sessions. Once Claude Desktop has read the change, engines that it can reach are told to stop checking paths themselves. Engines that haven't been told, for example while Claude Desktop is disconnected, keep checking paths against the old list.